**Q: For each user I want to see how much went to tokens versus web search versus running code, and ideally split the tokens further. Which grouping does that in the Claude Enterprise per-user cost report?**

On the legacy `GET /v1/organizations/analytics/user_cost_report` endpoint, `group_by[]=cost_type` returns one row per cost component: tokens, web search and code execution. `group_by[]=token_type` returns one row per token type, each marked `cost_type: "tokens"`. For your case, send both, which returns the per-token-type rows plus the web-search and code-execution rows:

```
GET /v1/organizations/analytics/user_cost_report?starting_at=2026-03-01T00:00:00Z&group_by[]=cost_type&group_by[]=token_type
```

These rows don't count toward `limit`, so a page may exceed it. A Claude Enterprise plan and a `read:analytics` key are required.